List Effective Spend Limits, a beta Claude API endpoint for Claude Enterprise organizations (not Claude Console organizations), can be called from the shell with curl:

```bash
curl https://api.anthropic.com/v1/organizations/spend_limits/effective \
    -H 'anthropic-version: 2026-10-21' \
    -H "Authorization: Bearer $ANTHROPIC_API_KEY"
```

The command issues a GET request with no body. The key in `$ANTHROPIC_API_KEY` travels as a Bearer token in the `Authorization` header, and a second header sets `anthropic-version` to `2026-10-21`. No query string is needed, since `limit`, `page`, `period[]` and `user_ids[]` are all optional.